**Q: We're on a HIPAA-ready Enterprise plan and comments are off in Security posture. Would adding CMEK bring them back?**

No. A data-handling setting that stops your organization from saving comments applies even when you also use customer-managed encryption keys (CMEK) or zero data retention (ZDR) for Claude Code. A comment is the written answer saved with an attestation, which records how your organization stands on a security control. Some data-handling settings, such as those of a HIPAA-ready Enterprise plan, can make comments unavailable. When your organization cannot save comments, the Security posture page in claude.ai displays no comment box and asks for no answer when someone attests.